**Q: If I give one heavy user a really high personal spend limit in Claude Enterprise, that overrides the org cap for them, right?**

No, it doesn't. Spend limits in Claude Enterprise cascade down from the organization level through groups to individual users, and a user can never exceed the organization-level limit. A generous individual limit gives that person room only inside the ceiling set for the whole org.

Suppose the organization limit is $10,000. Once the org reaches that amount, your heavy user loses access along with everyone else, whatever their personal limit says. If the org-wide ceiling is too low for expected usage, the Primary Owner or an Owner needs to raise the organization limit itself in Organization settings → Usage.